**Can someone show me a good `description` for a Claude Agent Skill? Mine all read like feature lists.**

A feature list covers half the job. The description in a Skill's YAML frontmatter must also say when the Skill applies, because Claude matches requests against that field to decide whether to trigger it. This frontmatter does both:

```yaml
---
name: pdf-processing
description: Extract text and tables from PDF files, fill forms, merge documents. Use when working with PDF files or when the user mentions PDFs, forms, or document extraction.
---
```

The first sentence is the "what": extracting text and tables, filling forms, and merging documents. The second sentence, beginning with "Use when", supplies the "when" by naming situations and topics that should bring the Skill into play. Keep your list of capabilities and add a sentence like that second one.